**I've hit two /terminal-setup failures in Zed: one about backing up the keymap, one about updating it. What's the difference in Claude Code's terms?**

Each points to a different step. `Couldn't back up your Zed keymap; not modifying it.` means Claude Code failed to copy `keymap.json` to a `.bak` backup file next to it, so it changed nothing. `Couldn't update your Zed keymap, so it was left unchanged.` means Claude Code merged its binding in, but the result didn't verify as a valid keymap containing that binding, so it threw the merged version away without writing it. One thing that can trigger the second message is a keybinding block with a duplicated key. For both, you can add the block printed in the message to the keymap's top-level array by hand.